The gates line in the plan produced by `/scaffold-commerce-agent`, a command of the commerce-builder Claude Code plugin in `anthropics/commerce-agents`, names four items for any commerce agent: fencing, provenance, caps and the prompt-stability test. A merchant agent, whose writes are staged changes that the host applies, adds three more to that line: guardrails, host approval and the approval surface. The user sees this list when the plan is played back for approval.